Claude Tag is Claude working inside a team's Slack channels, with accounts of its own in the tools the team uses. People tag Claude the same way they would tag a colleague. Claude Tag then picks up the work and follows through on it in the Slack thread. It is available to Claude organizations on a Team or Enterprise plan.